List Agent Versions is an endpoint of the Claude Managed Agents beta API that lists the versions of an agent. It uses the GET method, and the agent is identified by the `agent_id` segment of the path, which ends in `/versions`.

```
GET /v1/agents/{agent_id}/versions
```

The path extends `/v1/agents/{agent_id}`, which Get Agent uses with the same GET method.